**Carrying settings across a model switch**

Keeping an effort level, an inference location pin or fast mode while moving an agent to a new model requires sending those choices alongside the new model ID. An update to a new model resets each setting that it leaves out. In the Claude Managed Agents beta, all of them travel in one object, the `model` value of the agent update, under the keys `id`, `effort`, `inference_geo` and `speed`. Fast mode stays on only with `speed` set to `"fast"`, on a model that supports it. Put revised prompts and advisor changes into that request as well.